Panorama, the K-12 company that uses Claude in Amazon Bedrock, described its plans in Anthropic's case study. John Kennedy, formerly founder and CEO of Mesa (acquired by Panorama in 2023), said: "We're creating implementation models based on real educational data that districts can share, establishing clear pathways for responsible AI adoption." By developing education-specific AI implementations, Panorama aims to "increase capacity in K-12 education when it's most needed—reducing teacher burnout while enabling personalized learning experiences."